`/login` does not fix a failing `apiKeyHelper` in Claude Code. The output of the helper command takes precedence over a saved login for as long as the `apiKeyHelper` setting is present. The useful step is to run the configured command directly in your shell and reproduce the failure. If the command reports an expired session, re-authenticate with your credential provider, for example by signing in to your SSO or secrets vault again.